**Claude Sonnet 5.6 refused, and Claude Sonnet 5.5 never stepped in**

An application runs a Claude API message thread (beta) on Claude Sonnet 5.6 with Claude Sonnet 5.5 as its only server-side fallback, and a refusal comes back with no error about the fallback. One explanation is that the API couldn't rebuild the thread's conversation for the older model; the same might occur with Claude Opus 5.5 behind Claude Opus 5.6. To give that model its chance, drop `thread` and send the entire conversation. On threads, such a fallback model is silently skipped.